**How to read streaming errors from an older Claude Code version**

A log or screenshot from an earlier release may show wording or behavior that has since changed. Find the version with `claude --version`, then compare it with these thresholds.

| Before | What Claude Code did |
| :- | :- |
| v2.1.222 | It showed `The response above may be incomplete.` and failed the turn when the connection dropped or stalled after the response was finished. Later versions keep the complete response and end the turn normally, as they also do for a server error at that point. |
| v2.1.227 | It printed `Connection closed mid-response` for `Connection lost mid-response`, and `Response stalled mid-stream` for `The response stopped arriving`. |
| v2.1.242 | It let an unanswered streaming request run for the full `API_TIMEOUT_MS`, 10 minutes by default, before failing it. |
| v2.1.261 | It gave the retry the first attempt's deadline and omitted durations from `No response from API`. |
| v2.1.281 | It ended the turn with `API Error: Content block not found` for a dropped stream event that left a later event referencing absent content. That case now reads `Part of the response never arrived`. |

The related variant `The response stream was malformed` marks an event for a finished content block, or one with invalid JSON, no content, or content of the wrong type.

Treat old stall reports with care. A stall means that the streaming idle watchdog aborted an open but silent connection. Before v2.1.222, Claude Code counted only parsed response events on gateways set through `ANTHROPIC_BASE_URL` or `ANTHROPIC_AWS_BASE_URL`, so it could time out despite keep-alive pings. Upgrading removes those false timeouts. Gateways behind a provider base URL such as `ANTHROPIC_BEDROCK_BASE_URL` fall outside the byte watchdog.